**Keeping the login and the published record in agreement**

To pass domain verification, a publisher has to sign with the algorithm that the domain publicly declares. The declaration sits in the proof record, served either as a DNS TXT record or from `/.well-known/mcp-registry-auth`. For DNS it can be read like this:

```bash
dig TXT example.com +short
```

In the result, shaped `v=MCPv1; k=...; p=...`, look at the value after `k=`. When authenticating to the MCP Registry (currently in preview) with `mcp-publisher login dns` or `mcp-publisher login http`, that value is what `--algorithm` has to match.